**Someone told me the Jotform connector in Claude has dedicated tools for submissions, including one for exporting them. True?**

That is correct. Jotform's listing in the Claude marketplace includes four tools named for submissions, meaning the responses a form collects: `create_submission`, `list_submissions`, `export_submissions` and `analyze_submissions`. The listing provides the names only and does not specify export formats or parameters. It does say that the connector lets you view submissions in real time, filter responses using natural language, and summarize or compare what came in.